**Q: New to the Python Agent SDK here. I'd like to see when things like PreToolUse or Stop fire, right alongside the other messages I'm iterating over. Is that possible?**

It is, through the `include_hook_events` option on `ClaudeAgentOptions`, which version 0.1.74 of the Claude Agent SDK for Python added. PreToolUse, PostToolUse and Stop are hook events. When the option is set, the CLI emits these and other hook events, and the message stream yields them as `HookEventMessage` objects.

```python
from claude_agent_sdk import ClaudeAgentOptions

options = ClaudeAgentOptions(include_hook_events=True)
```

If you have used the TypeScript SDK, this option matches its `includeHookEvents`.